A review bot has told Olga that her anthropic-sdk-typescript change would be more robust with extra checks on the kind of each incoming value. Should she add them?

The "Parse, don't validate" rule in the repository's CLAUDE.md says a bot's finding isn't a reason. Type checking is left to the language's type checker. A runtime check belongs only where code can't go on without it, such as an error code that must be a string to dispatch on. Before adding `typeof` or `instanceof`, Olga would name in the PR description what real input reaches it and whether the rest of the SDK checks the same value.

The rule doesn't cover `null` checks on optional values, values deciding security or permission questions, a tool runner parsing a model's tool input into the tool's declared type, or reading into a possibly non-object error body where that read would otherwise throw.